A planned key change for agent identity in self-hosted Claude Managed Agents replaces the key that signs the short-lived tokens naming each agent. It proceeds in order. Publish the new key first. Wait until every receiver, meaning each MCP server or gateway that checks the tokens, has that key. Only then have your servers sign with it. The old key stays published until the tokens it signed expire, and the `published_key_files` setting is the one to consult for that.